**Q: The MCP server I want to connect uses OAuth. Where does Claude Managed Agents keep that login, and what can I do with it over time?**

It goes in a vault, the Claude Managed Agents resource that holds credentials. The setup is split in two: the MCP (Model Context Protocol) server is declared on the agent, while its credential is injected from a vault at the session.

Vault operations cover a credential's life from start to finish. You create a vault, add a credential to it, rotate that credential when it changes, and archive at the end. OAuth refresh is also part of vaults and has a defined shape, which is the piece most relevant to your OAuth-based server.